Evidence of who attested to a security control on the Security posture page in claude.ai can survive four events: clearing the attestation, replacing it, deleting the attesting account, and deleting the organization. The attestation's written comment is never part of this surviving entry. The entry is a separate record, and the place that can hold it is the Activity Feed.